Having covered retail for years, a business journalist is assigned a story on cloud computing growth. She doesn't know which figures exist for the sector and worries about drawing conclusions from incomplete numbers.

Building the analysis incrementally with Claude suits her situation: retrieve the data first, then analyze it. She sends three prompts in turn, each resting on the one before:

```
First, retrieve Amazon's segment revenue for the last 8 quarters and show me what's available
```

```
Now calculate the growth rate for AWS specifically
```

```
Finally, compare AWS growth to Azure's growth over the same period
```

Starting with retrieval reveals data gaps before they affect conclusions and avoids wasted calculations on incomplete data. She can also reshape the analysis around what turns out to be available. The method is particularly useful for unfamiliar companies or sectors, where the available data may be unknown until work begins.